**I added `disableLocalConfigCache` to our MDM profile and Claude Desktop ignores it. What is it supposed to do, and where does it go?**

Only the Enterprise Admin Console can set `disableLocalConfigCache`. Claude Desktop ignores it in an MDM (device management) profile, in the local configuration file and in a bootstrap server's response.

The key is a boolean, `false` by default, available since version 2.7032.0. When it is on, the app keeps only your organization ID and restrictions on disk between launches, and not the organization's name or anything you have allowed. A copy saved earlier is cut down at the next launch that reaches the Admin Console. Turning it on also means the app's crash reporting does not start on those devices.